# Decision guide: making part of a Claude Fable 5.2 conversation cheaper

A long agent conversation on the Claude API builds up a prompt cache, a stored prefix that later requests reuse. These options differ in what happens to it when easier work comes up.

**Switch the main loop to a cheaper model?** This forces a full rebuild. Caches belong to one model, and no message type carries them across a switch. Thinking blocks, the reasoning stored in earlier turns, add a second effect: models released before Claude Fable 5.2 or Claude Mythos 5.2 cannot read the thinking blocks of those two models, so the API drops such blocks when they are replayed to an earlier model.

**Hand the sub-task to a subagent?** This is the recommended way to use a cheaper model. The main loop stays on Claude Fable 5.2 with its cache, and a spawned subagent handles the cheaper work.

**Stay on the model and change effort?** Editing the top-level `effort` invalidates the messages cache. Appending this message to `messages[]`, with a real level in place of the dots, preserves it:

```
{"role": "system", "content": [], "output_config": {"effort": ...}}
```

It sits behind the beta header `mid-conversation-output-config-2026-07-01`. Supported models are Claude Fable 5.1 and 5.2, Claude Mythos 5.1 and 5.2, Claude Opus 5, 5.5 and 5.6, Claude Sonnet 5.6 and 5.5, and Claude Haiku 5.5 (thinking on only).

**Whichever option is chosen,** return readable thinking blocks unchanged, which keeps the cache whole. Any block that the API drops on a request, including through a history-editing-check `drop_block`, alters the messages cache from that point forward. A drop by itself leaves the tools and system caches intact, and it has no cache-preserving alternative.